**Support reply: "My session's geo and effort differ from my agent's"**

Thanks for writing in about your Claude Managed Agents (beta) session. You created it with an `agent_with_overrides` object whose `model` contained only an `id`, and the result you saw follows from that. A `model` override replaces the agent's entire `model` object, so two of your agent's settings were not carried over. With no `effort` in the override, the session used that model's default effort level. With no `inference_geo`, the agent's pin was cleared and the session followed your workspace's `default_inference_geo`.

To fix the geography, include `inference_geo` in the override. It pins where that session's model requests are served, and it works even for an agent whose model was never pinned. This Python request keeps a `claude-opus-5-6` session on US inference:

```python
session = client.beta.sessions.create(
    agent={
        "type": "agent_with_overrides",
        "id": agent.id,
        "model": {"id": "claude-opus-5-6", "inference_geo": "us"},
    },
    environment_id=environment.id,
)
print(f"Inference geo: {session.agent.model.inference_geo}")
```

The model `id` is written out even if your agent already uses that model, because nothing from the old object is kept. The printed value confirms the pin. The geo that you send is validated against the workspace's `allowed_inference_geos` at the moment the session is created.

To fix the effort level, add `effort` next to `id` and `inference_geo` in that same `model` object. Choose a level that the model supports, since any other level is rejected with a 400 error.

If you run on Amazon Bedrock, note that most session samples need changes there.